The billing partner at a law firm tracks everything by client-matter number. He asks the IT manager whether the firm's Claude usage can be reported the same way, or whether finance has to invent a new scheme just for AI costs.

No new scheme is needed. Project tags, a beta feature of Claude Enterprise announced on November 6, 2026, let Claude Enterprise report spend against the codes a finance team already uses, such as a charge code or a client-matter number. A tag is created once by an Owner and given a value on each project. At this firm, each project would carry its client-matter number as the value, and the spend report would group by those numbers. Only work inside a tagged project counts, so the value should be set before work on the matter begins.